**How do I tell whether polls are available in a Zoom webinar I've embedded on the web?**

Ask the polling client. The Meeting SDK webinars reference in the Zoom plugin, a partner-built Claude plugin in the anthropics/knowledge-work-plugins repository, starts Web SDK polling by getting a polling client from the main `client` object, which is created with `ZoomMtgEmbedded.createClient()`. That polling client has an `isPollingEnabled()` method that checks whether polling is available.

```javascript
// Get polling client
const pollingClient = client.getPollingClient();

// Check if polling available
const isAvailable = pollingClient.isPollingEnabled();
```

The same `pollingClient` is also the object that an attendee uses to submit a poll answer, through `submitPollAnswer`.